Four engineers at a ferry operator share one troubleshooting note for their timetable agent, and each uses a different tool. The note says "filter by type, latest first, one result," and each engineer needs the right spelling.

Listing session events in Claude Managed Agents (beta) takes three parameters whose names vary by client:

| Base name | CLI | C# and Go |
| --- | --- | --- |
| `types` | `--type` | `Types` |
| `order` | `--order` | `Order` |
| `limit` | `--max-items` | `Limit` |

With curl, the type filter is written `types[]`. Two CLI flags are easy to guess wrong: `--type` is singular, and the limit becomes `--max-items`. To fetch the event that explains why a session went idle, the values are the same in every client: `session.status_idle` for the type, `desc` for the order, and `1` for the limit.